**Ten tools for the Hugging Face Hub and Gradio apps**

Ten tools are named on the Claude marketplace page that connects Claude to the Hugging Face Hub and to Gradio apps. Two of the names begin with `hf_`: `hf_whoami` and `hf_doc_search`. Another two begin with `model_` (`model_search` and `model_details`), and two more with `dataset_` (`dataset_search` and `dataset_details`). The names `space_search` and `paper_search` bring the count to eight. The final pair is `gr1_flux1_schnell_infer` and `gr2_0_abidlabs_easyghiblis_ndition_generate_image`. All ten belong to the marketplace listing titled Hugging Face.